**Q: Maven shop. What goes in the pom.xml for calling Claude in Microsoft Foundry from Java?**

Add two dependencies from the group `com.anthropic`: the core SDK, `anthropic-java`, and the Foundry artifact, `anthropic-java-foundry`. Both use version 3.27.0.

```xml
<dependency>
    <groupId>com.anthropic</groupId>
    <artifactId>anthropic-java</artifactId>
    <version>3.27.0</version>
</dependency>
<dependency>
    <groupId>com.anthropic</groupId>
    <artifactId>anthropic-java-foundry</artifactId>
    <version>3.27.0</version>
</dependency>
```

Should a project of yours use Gradle instead, the same pair looks like this:

```kotlin
implementation("com.anthropic:anthropic-java:3.27.0")
implementation("com.anthropic:anthropic-java-foundry:3.27.0")
```

Include both lines or both blocks, because the Java setup for Foundry calls for the two artifacts together. Microsoft Entra ID authentication additionally needs `com.azure:azure-identity`, at the latest version on Maven Central.